Gym members tap "plan my week" in a fitness app and watch several screens of text arrive, though the app only needs exercises, sets and days. Most of the Claude API response time goes to writing visible output.

Shortening the output comes first. The developer specifies an output shape, uses structured outputs for the plan's fields, and asks for no commentary between tool calls. Only then is faster output worth considering: fast mode, which costs more, or a different model.

An output shape can cut content the task needs. If the tight format leaves no room for warm-up instructions, the plan arrives sooner and is worse. The app's coach also runs as an agent, and in an agent shorter replies change what happens next. Both risks are reasons to run the project's whole eval before calling the shorter format a win.